Can a Claude Managed Agents session that is already under way be switched so that its agent reads messages and keeps going during tool calls? It cannot. That behavior is chosen at creation only and stays off unless requested, so getting it means starting a new session. It also alters how the client answers calls. The option is `async_tools`, included in this TypeScript request:

```ts
await client.beta.sessions.create({
  agent: agent.id,
  environment_id: environmentId,
  async_tools: { type: "enabled" },
  title: "Hello World Session",
});
```